Context in a prompt matters when using the Claude API's text editor tool (`str_replace_based_edit_tool`, type `text_editor_20250728` for Claude 4 and later models). Stating which files to examine or which issue to address helps Claude identify the right files and make appropriate changes. "Can you fix my code?" is the less helpful form. A better one reads: "There's a syntax error in my primes.py file that prevents it from running. Can you fix it?"